Hannah's company sells professional piano tuning, yet her ads seem to attract people hunting for free lessons who click and never book. She wants those searches found and blocked, but she wants to see the list before anything changes.

In Claude, the Windsor.ai for Search Ads plugin provides this slash command:

```
/search-terms
```

It finds search terms, the words people actually typed, that spend without converting on Google Ads or Microsoft Ads (Bing Ads). It then adds them as negative keywords, which are terms an ad should not show for. That second step happens only after she approves. The command names those two platforms, Google Ads and Microsoft Ads. Hannah runs it, reviews the terms that cost money without producing bookings, and gives her approval before they become negative keywords.